At an architecture firm, one person wrote excellent instructions that make Claude format project proposals in the house style. The IT administrator has been emailing the ZIP file to each new hire with a note on how to upload it, and some colleagues never get around to it.

The ZIP is a custom skill: a folder with a skill.md file that gives Claude specialized knowledge and workflows specific to an organization. On Claude Team and Enterprise plans, a skill can be provisioned for the organization, which makes it available to all users in that organization. The firm is on a Team plan, so the administrator provisions the proposal skill and stops emailing the file. As with any Claude skill, code execution has to be enabled for it to work.